`generateWeeklyReport()` is the meeting report example in the Zoom plugin's guide "Backend Automation with Server-to-Server OAuth". It calls GET `https://api.zoom.us/v2/report/users` with a Bearer token, sets `from` and `to` to the start and end of the week, and returns the `users` field of the response.

```javascript
const response = await axios.get(
  'https://api.zoom.us/v2/report/users',
  {
    params: {
      from: startOfWeek(),
      to: endOfWeek()
    },
    headers: { Authorization: `Bearer ${token}` }
  }
);

return response.data.users;
```